Who assembles the request? That question settles whether you must prepare for the 400 error that Claude Fable 5.2 and Claude Mythos 5.2 return when content before a thinking block has changed, a test known as the prefix check. If you don't build requests yourself and one of four Anthropic products does it, nothing changes for you. Those four are claude.ai, Claude Code, the Claude Agent SDK, and Claude Managed Agents.